# Creating a Workspace with the Claude API

The organization part of the Claude API, which is in beta, creates a Workspace through one endpoint: `POST /v1/organizations/workspaces`. Two request headers are defined for it, and both are optional. `anthropic-version` is a string, and `anthropic-beta` is an array of beta values.

Only one body parameter is required. `name` is a string of at least 1 and at most 255 characters, so the smallest valid body looks like this:

```json
{ "name": "Support Bot" }
```

Six more parameters are optional: `data_residency`, `display_color`, `external_key_id`, `inference_data_privacy`, `tags` and `user_profile_id`.

Leaving out `data_residency` still gives the Workspace a residency configuration. It receives `workspace_geo: "us"`, `allowed_inference_geos: "unrestricted"` and `default_inference_geo: "global"`. In plain terms, workspace data is stored in the `"us"` region, every inference geo is permitted, and requests that omit the geo parameter use `"global"`.

Two of the optional parameters label the Workspace. `display_color` is a hex color code that represents the Workspace in the Anthropic Console. It has a maximum length of 7 and must match `^#[0-9A-Fa-f]{6}$`, which means a `#` followed by exactly six hex digits in either letter case. `tags` holds user-defined key-value pairs whose values are strings, with one naming restriction: a key may not begin with `anthropic`.

A request body that uses both labels:

```json
{
  "name": "Support Bot",
  "display_color": "#1A73E8",
  "tags": {
    "team": "support",
    "stage": "production"
  }
}
```

This Workspace takes the default data residency described above, because the body has no `data_residency` object.